Binder Gauntlet's declared use case template, in Anthropic's anthropics/life-sciences repository, has an exclusions paragraph that limits data and scope as well as design targets. The adopting organisation states that it will not submit patient-derived sequences, protected health information or customer-level clinical data. It also states that it will not use the program's grant for work outside the categories named in the statement.